**A teammate clicked the little eye next to our MCP tunnel's token in the Claude Console. Is there any trace of that, or does only rotation get logged?**

Both actions leave a record. Each reveal and each rotation of a tunnel token is written to your organization's Compliance API activity log.

That eye icon, labeled **Show token**, is the normal way to fetch the token by hand. It sits beside **Token** on the tunnel's detail page. After revealing the value, use the copy icon and put it into the secret store of your tunnel stack, the software in your network that dials in with this token. Treat the token as a secret. MCP tunnels on Claude Platform are in research preview.